The dispatcher in a Kubernetes deployment of self-hosted Claude Managed Agents checks every 5 minutes, and whether it records an agent's pause determines what happens to the days of `dispatcher.retentionDays`. If it recorded the pause, those days restart from zero. If it didn't, they don't restart. Recording happens only while `dispatcher.retentionDays` is above `0`. Deployments that aren't on the latest release should also check whether the setting can delete files during a pause.